Literature Integration Point 2 is the literature search built into Phase 3 (Risk Analysis) of the complete workflow in the scientific-problem-selection skill of Anthropic's Bio-Research plugin. It looks for technical precedents, meaning whether the method has worked before, and for biological evidence, meaning what is known about the system under study. It also identifies benchmarks such as success rates and effect sizes, and assesses whether the project's timeline is realistic.